**Putting the running total in a "top up?" email**

An agency's SEO audit service emails clients when their audit stops for lack of funds, and the message should quote the cost so far. The developer planned a second API call to fetch that figure after each stop.

The extra fetch is unnecessary on Claude Managed Agents. When a session pauses at its budget (the spending cap set at creation), the stream always delivers `session.usage` immediately before the `session.status_idle` event whose `stop_reason` is `budget_reached`. That usage event is a snapshot of the session's cumulative usage and tracked list cost. Keeping the latest one is enough, as in this Python SDK loop, where `send_top_up_email` is the agency's own function:

```python
last_usage = None
for ev in client.beta.sessions.events.stream(session_id=session_id):
    if ev.type == "session.usage":
        last_usage = ev
    elif ev.type == "session.status_idle" and ev.stop_reason.type == "budget_reached":
        send_top_up_email(last_usage.list_cost)
```

Read the session's stream for this; child threads' own streams do not carry `session.usage`.